The Always allow limit in Claude's Microsoft 365 connector covers 11 Outlook, Calendar and Teams tools on Team and Enterprise plans. Always allow is the choice that lets Claude use a tool without asking first. Users can't pick it for these tools unless an admin has set that tool to Always allow on or after November 9, 2026. Otherwise the user confirms each use until the limit is removed on or after December 9, 2026. Organizations that first added the connector after November 9, 2026 are exempt. Organizations that have enabled HIPAA aren't part of these changes to default blocks and limits.